"If it hit the limit, ask for the rest" is the rule in a sales-proposal generator. Its code assumes that every cut-off response from Claude can be continued, and one day it finds nothing to continue with.

The tool uses Resumable Messages, a Claude API beta (header `resumption-2026-10-08`) that can pause a long turn and return a resumption token. The pausing stops are `max_tokens`, `server_timeout` and `pause_turn`, but none of them guarantees a token. A short response, for example, might not get one.

The token decides, not the stop reason. If `stop_details.resumption` has the type `available`, send the token back. If it doesn't, the client can't resume and applies the handling for that `stop_reason`. These three tokenless stops are then treated like `tool_use`, `refusal` and `model_context_window_exceeded`, where the stop reason also determines the next step. At a `refusal`, don't run the tool calls.